**Human-approval hooks in Claude Code**

A human-approval hook is a Claude Code hook that asks a person to approve an action. Its place is among the gates of the deploy stage, called Stage 5: Deploy in Claude Academy's AI-native SDLC playbook, and not in the build phase. An approval prompt during the build puts a person back on the critical path of all the sessions running in parallel. Build-phase hooks handle other jobs, such as blocking edits to protected paths or running the formatter and linter.